**I thought every Managed Agents resource had the same role check. True?**

Not quite. A login used with the Anthropic Terraform provider on the Claude API acts with your role, and Claude Managed Agents resources fall into three tiers:

- Memory stores and memories need no developer role.
- Agents, deployments, vaults, vault credentials and environments can be read with a lower role such as user or billing, but changing them needs at least a developer role.
- Skills (`anthropic_skill`) are the strictest, since even reading them takes at least a developer role.

Moving to a personal key scoped to a workspace doesn't get around role checks. That key is limited by its owner's role too, including on skills and on reading environments.